A freelance illustrator pays for several drawing apps, a stock photo service and a cloud storage plan, each on its own virtual card. She already works in Claude most days and would like to look after those cards and see where her money goes without switching to a separate dashboard.

The Privacy.com plugin fits this need. It is listed in the Claude marketplace at claude.com/marketplace/plugins/privacy, under the line "Manage virtual cards and track your spending patterns." Its purpose is to let a person do both of those things directly from Claude. The illustrator opens that listing and selects "Add to Claude," a link that opens in a new tab. The plugin's tools include list_cards and list_transactions, which match her two goals: reviewing her cards and following her spending patterns.